**Worked example: how a generated skill handles a question about "users"**

Suppose a company has a data analysis skill generated from the template in the data-context-extractor skill, which belongs to the data plugin in Anthropic's anthropics/knowledge-work-plugins repository. An analyst asks how many users the company has. Three sections of the template bear on the answer.

**Resolving the term.** Entity Disambiguation instructs the skill to clarify which entity a person means when a listed term comes up. The template's example format, which is customized based on discovery, shows that "User" may be an Account, meaning an individual login or profile, or an Organization, meaning a billing entity that can have multiple accounts. Each meaning is tied to a table and an ID field, so the clarification determines what gets counted.

**Connecting entities.** If the answer needs two entities together, the relationships list supplies the relationship type and the join key for each pair:

```markdown
- [ENTITY_1] → [ENTITY_2]: [RELATIONSHIP_TYPE] (join on [JOIN_KEY])
```

Company vocabulary in the question is covered by Business Terminology, a table of Term, Definition and Notes. Notes holds context or gotchas, and acronyms appear with their full names.

**Filtering the rows.** Standard Filters always apply unless the skill is explicitly told otherwise. They exclude test and internal data, and invalid or fraudulent records:

```sql
-- Exclude test/internal data
WHERE [TEST_FLAG_COLUMN] = FALSE
  AND [INTERNAL_FLAG_COLUMN] = FALSE

-- Exclude invalid/fraud
  AND [STATUS_COLUMN] != '[EXCLUDED_STATUS]'
```

A "When to override" list beneath the filters names scenarios in which normally excluded data is included, each with its condition. With no matching scenario and no explicit instruction, the count keeps the filters.